**Q: Our team handles board work, public company reporting and subsidiaries. Apart from M&A, what settings do the other modules in the corporate-legal plugin hold?**

The `/corporate-legal:customize` skill in Anthropic's anthropics/claude-for-legal repository lists settings for three modules besides M&A.

- **Board & Secretary** covers the house consent format, signatory preferences and committee structure.
- **Public Company** covers the reporting calendar, disclosure controls and 10-K/10-Q review timing.
- **Entity Management** covers the entity table, registered agent, filing jurisdictions and annual report calendar.

Note that two different calendars appear: the reporting calendar belongs to the Public Company module, while the annual report calendar belongs to Entity Management. Any of these values can be adjusted by running `/corporate-legal:customize` and naming the module or describing the change.